**16,000 or 64,000: which output limit?**

Two numbers matter for long-running Claude Opus 5.6 conversations in the Messages API. The floor is 16,000 tokens in general, and it rises to 64,000 when the request runs at `xhigh` or `max` effort. A limit such as 4,096 falls below both. These floors apply to `max_tokens` (`maxTokens` in Java and PHP, `MaxTokens` in C# and Go) on requests that can compact, because the summaries Claude Opus 5.6 writes for the beta compaction feature are long and may end up incomplete or missing under a low limit.

```json
"max_tokens": 16000
```